**Do I have to delete my organization webhook and create it again to get a fresh signing secret? Using Rust.**

No, the Anthropic Rust SDK has a beta method for exactly this, and it works on the endpoint you already have. Call `client.beta().organization().webhooks().regenerate_signing_secret(WebhookRegenerateSigningSecretParams)`.

The method sends `POST /v1/organizations/webhooks/{webhook_endpoint_id}/regenerate_signing_secret`, where `{webhook_endpoint_id}` identifies the organization webhook endpoint whose secret you are regenerating. Awaiting the call returns a `BetaOrganizationWebhookEndpointSigningSecret`. That return type is specific to this method, whereas `retrieve` and `update` on the same resource return `BetaOrganizationWebhookEndpoint`.